`/logout` is the Claude Code command for signing out. Before version 2.1.323, running it in a background session had no effect. Claude Code 2.1.323 changed that, and in a background session the command now does what it does in a terminal: it signs out every session on the computer, deletes stored MCP logins and plugin secrets, and ends the session. Its reach therefore extends beyond the one background session in which it is run.